While building an inventory-reconciliation agent in Python, a developer writes a small wrapper that attaches a special header to every Claude Managed Agents call. She wonders whether the wrapper is needed.

Claude Managed Agents, Anthropic's hosted surface for server-managed stateful agents, is in beta and does require a beta header: `managed-agents-2026-04-01`. With the Anthropic SDK she doesn't have to supply it by hand for the core resources, because the SDK sets it automatically on every call in these four namespaces:

```text
client.beta.agents.*
client.beta.environments.*
client.beta.sessions.*
client.beta.vaults.*
```

Her calls for agents, environments, sessions, and vaults all go through those namespaces, so the wrapper can be deleted. A teammate testing with cURL has no SDK doing this for him, and his Managed Agents requests must carry `managed-agents-2026-04-01` themselves.